Anthropic access programs don't all work alongside Enterprise Frontier Safeguards (EFS), which is in beta. Some of them can't be combined with EFS. The Cyber Verification Program is one that can. Because of these conflicts, a company that uses Claude and wants EFS should tell its Anthropic account team or Anthropic support which programs its organizations use.